**How does `/write-query` structure a multi-step query?**

With CTEs, the common table expressions written as WITH clauses. The `/write-query` skill in Anthropic's Data Analyst plugin gives Claude three structure rules for the SQL it writes. The first is to use CTEs for readability when a query has multiple logical steps. The second is to keep one CTE per logical transformation or data source. The third is to name each CTE descriptively. The skill offers `daily_signups`, `active_users` and `revenue_by_product` as examples of the kind of name it means.